The algorithmic-art skill in Anthropic's anthropics/skills repository gives Claude a critical reminder about its template, `templates/viewer.html`: "The **template is the STARTING POINT**, not inspiration." The algorithm is where Claude creates something unique. It should not copy the flow field example, and should instead build what the algorithmic philosophy, its written description of the computational approach, demands. The exact UI structure and Anthropic branding from the template are still kept.